Using `aud_tenant`, the per-account identifier that you give customers, adds three duties for an authorization server that accepts Claude Managed Agents workload authorization grants (short-lived agent JWTs, beta, by request). Reject any grant that omits it. Confirm that the account it names belongs to the customer identified by `iss`, the customer's issuer URL. Then issue the access token for that account. Servers that don't use `aud_tenant` have no such check to run.